**Slash commands in Anthropic's Product Management plugin**

Anthropic's Product Management plugin, from the knowledge-work-plugins repository, exposes seven slash commands. `/write-spec` drafts a feature spec or product requirements document, `/roadmap-update` creates, updates, or reprioritizes a roadmap, and `/stakeholder-update` produces a status update. `/synthesize-research` handles user research, `/competitive-brief` creates a competitive analysis brief, `/metrics-review` analyzes product metrics, and `/brainstorm` works through an idea, problem space, or strategic question with a thinking partner.